Since Claude API billing counts generated tokens rather than the allowance granted, an agent can be given plenty of room per response without paying for the unused part. Allow 64,000 tokens for agentic work. If losing one attempt to truncation would be expensive, allow the maximum of 128,000. Stream responses at these sizes. The parameter that holds this allowance is `max_tokens`.